Several permission requests sometimes pile up at once while Oskar lets Claude Code work through a large task. He approves one, another appears, and he has no idea whether he's nearly finished or has many left before he can step away for lunch.

Claude Code 2.1.286, released on September 30, 2026, added a count to the permission prompt for exactly this case. When several permission requests stack up, the prompt shows a figure such as "2 of 5", which tells Oskar where he is in the stack and how large it is.

He only needs to glance at the prompt while answering. If no count appears when requests stack up, he can check his installed version:

```
claude --version
```